An MCP discovery-cache entry in Claude Code passes through three age bands, checked when Claude Code starts. A fresh entry is used as is. A somewhat older entry is still used, but a background refresh begins. An entry past `MCP_DISCOVERY_CACHE_MAX_STALE_S` (4 hours unless changed) is thrown away. The boundary between the first two bands is 900 seconds by default, and the variable that moves it is `MCP_DISCOVERY_CACHE_TTL_S`. Claude Code won't let that value exceed the maximum stale age. The cache itself is off by default unless a gradual rollout has enabled it for the account.